`summarize-channel` is a command in the partner-built Slack plugin, which is kept in Anthropic's GitHub repository anthropics/knowledge-work-plugins. Its file is `partner-built/slack/commands/summarize-channel.md`, and the file's front matter describes it this way:

```
---
description: Summarize recent activity in a Slack channel
---
```

The command's input is a channel name, which arrives in `$ARGUMENTS`. Its instructions begin "Given the channel name provided in $ARGUMENTS (strip any leading `#`)", so a name typed with Slack's `#` prefix has that character removed.